**Textbook passage: how far each Claude API carries image input**

Claude's vision feature, meaning its ability to take images as input, is reachable through two APIs: the Messages API and Claude Managed Agents. Every Claude model accepts images, and vision is always on in both APIs, so a developer has nothing to enable. The two APIs differ in how many platforms they cover.

The Messages API has the wider coverage. It supports vision for all models on seven platforms:

1. Claude API
2. Claude Platform on AWS
3. Claude Models on Google Cloud (Anthropic managed)
4. Amazon Bedrock
5. Amazon Bedrock (bedrock-runtime)
6. Claude Models on Google Cloud (Google managed)
7. Microsoft Foundry

Platforms 4, 5 and 6 attach conditions. They take only base64 sources, in which the encoded image travels inside the request body, and they allow a smaller request overall.

Managed Agents covers fewer platforms. Vision inside Managed Agents is listed for the first four entries only: the Claude API, Claude Platform on AWS, Claude Models on Google Cloud (Anthropic managed) and Amazon Bedrock. Within that group, Amazon Bedrock alone confines images to base64 sources.

Microsoft Foundry shows why the two lists need separate reading. Its Messages API vision covers all models and has no platform-specific source or size restriction listed, which makes it one of the least constrained entries in the first list. It nevertheless has no Managed Agents entry for vision, so it is missing from the second list. Amazon Bedrock is the reverse case: it carries restrictions in the Messages API, yet it appears in both lists.